**Does archiving an MCP tunnel revoke its tokens?**

*I archived our compromised Claude Enterprise tunnel, so its tokens are dead, right?*

No, archiving leaves the tokens unrevoked. An Owner revokes them as a separate step:

1. On the **Tunnels** page in Organization settings, set **Status** to **All**.
2. Open the archived tunnel.
3. Revoke each token listed under **Setup tokens**.
4. Revoke each token listed under **Connect tokens**.

Should a revoke fail, tell the engineer who runs the tunnel stack. One exception applies: skip this whole step for a tunnel whose banner said "This is a beta tunnel."